Anthropic's Pricing page, at https://platform.claude.com/docs/en/about-claude/pricing, gives the complete pricing for Claude Platform. Its contents include batch discounts and prompt caching rates. Base token prices, such as $4 per million input tokens and $20 per million output tokens for Claude Opus 5.6, also appear in the model comparison, while the Pricing page is where a developer finds the full picture with batch and caching figures.